**Hostnames with a region that Agent Proxy signs**

Agent Proxy, which signs outbound requests for a Claude Tag custom connector of type **AWS SigV4**, accepts three hostname forms that contain a region:

* `service.region.amazonaws.com`
* S3 virtual-hosted-style endpoints, such as `my-bucket.s3.us-east-1.amazonaws.com`
* Hosts with extra parts before the service name, provided the region is the last part before `amazonaws.com`, such as `api.ecr.us-east-1.amazonaws.com` or `abc123.execute-api.us-east-1.amazonaws.com`

It also signs hosts with no region for S3 and a fixed set of services. A request to any other hostname fails before it reaches AWS.